The URL is spelled correctly and the key is valid, yet Priya's deployment job gets a `404` whenever it tries to update which network addresses her company's Claude organization accepts. She has started to suspect that the endpoint doesn't exist.

The endpoint is Replace IP Allowlist in the Claude API, `POST /v1/organizations/ip_allowlist`, and it is part of the beta IP Allowlist API. Every request must carry this beta header:

```
anthropic-beta: admin-ip-allowlist-2026-10-22
```

A request without the header returns `404`. So does a request from an organization that is not enabled for this beta, which is the next thing Priya should consider if the header is already present. The API is available to Claude Enterprise and Claude Console organizations, but not to organizations managed through a cloud provider.